The Message Batches API raises the output ceiling of Claude Opus 4.6 to 300K tokens when a request uses the `output-300k-2026-03-24` beta header. The synchronous Messages API limit for the model is 128K tokens. This larger output is a beta capability. It extends to Claude Opus 5.5, Claude Opus 5, Claude Sonnet 5.5, Claude Sonnet 5, Claude Haiku 5.5, Claude Opus 4.8, Claude Opus 4.7, and Claude Sonnet 4.6 through the same header.